An accuracy of 94%, against 38-46% for other models, is the figure Anthropic's April 2026 article gives for tasks such as mapping the labels in financial statements to standardized taxonomy codes. The higher score came from specialized recall models, a set that mixes models built with Claude as the foundation and proprietary ones. They were trained by Kepler, the startup behind the Kepler Finance research platform.